An organization that wants to see cost per team or project, without changing its caps, pooled budgets, or routing, can have a Claude apps gateway record a group name with each request's tokens and cost. The group has to be one that the identity provider already sends for those developers, and it is set in their Claude Code settings. Upgrade first: each gateway replica and each developer machine must run Claude Code v2.1.327 or later before you log spend by group.